`supportsFastMode` is a per-model field in the `inferenceModels` list of Claude Desktop on third-party (3P) 20.10192.0 or later. Setting it to `true` lets users turn on fast mode, which answers faster at a higher per-token price, in Code sessions for that model. This configuration marks Claude Opus 5 and leaves Claude Sonnet 5 unmarked:

```json
{
  "inferenceModels": [
    { "name": "claude-opus-5", "supportsFastMode": true },
    "claude-sonnet-5"
  ]
}
```

The Opus entry is an object with the ID in `name`, while the Sonnet entry is a plain ID string.